Theo, a product engineer, linked his issue tracker to his claude.ai account last month. Now he is trying Claude Code and expects to set up the same integration again by hand.

He doesn't have to. What he added is a connector: an MCP server attached to a claude.ai account rather than configured in Claude Code. The condition is that he signs in to Claude Code with that same account. His connectors then show up next to the servers he added locally when he runs:

```
/mcp
```

Connectors are not only a personal feature. Organizations can also provision them and set per-tool controls on them, so Theo's company could supply connectors of its own.